A graduate student's conference deck is nearly finished. One title has a typo, a chart sits slightly too large, and an accent color looks off. She is about to write a prompt for each fix.

Claude Design, Anthropic's beta tool for making visuals with Claude, has direct editing tools for these jobs: rearrange, delete, edit text, resize, and change colors. Nate Parrott, a product designer at Anthropic, advises in his July 24, 2026 article, "Make the last mile manual," meaning that final touches should be done with those tools instead of by prompting. He gives two reasons. Direct edits use no tokens, the units of text a model processes. And small calls like sizing and alignment are, in his view, better eyeballed anyway. The student can fix the typo, shrink the chart and swap the color by hand.